**Our parent org key gets a 400 when I group costs by `cost_code`. Why?**

The Usage and Cost Analytics API on Claude Platform (reports by project and project tag are in beta, header `analytics-usage-cost-2026-08-24`) doesn't allow project tags with that key. A parent organization's key reports across its child organizations, but each organization has its own tags. Any usage or cost request made with the parent key that groups or filters by project tag therefore returns a `400` error. Both of these forms fail:

```
group_by[]=tags.claude_project[cost_code]
tags[claude_project][cost_code][]=CC-4410
```

The first is a group-by and the second is a filter. To get a project tag report, send the request with each child organization's Analytics API key, one organization at a time.